Kenji, a backend engineer whose team writes everything in Go, wants to let an LLM call some of the team's functions. He has started sketching the message handling by hand and wonders whether a ready-made package exists.

One does: the Go SDK for the Model Context Protocol (MCP), used to build servers that expose tools, which are functions an LLM can call with user approval. Inside an initialized Go module, he adds it with:

```bash
go get github.com/modelcontextprotocol/go-sdk/mcp
```

The import path in code is the same string:

```go
import "github.com/modelcontextprotocol/go-sdk/mcp"
```

Types from the package are then referenced with the `mcp` prefix, such as `mcp.CallToolRequest`, `mcp.CallToolResult` and `mcp.TextContent`. The MCP weather server tutorial for Go uses this package and requires Go 1.25 or higher, which Kenji can confirm with `go version`.